A change-approval form at a hotel-chain software team asks two things about every outside party: what access it gets, and how to revoke it. The developer filling it in is linking an AWS account and a Google Cloud project to the company's Anthropic organization, and hoped to copy one answer for both. Creating a linked cloud account includes a step to grant verification access, which gives Anthropic read access to your cloud. What that access covers is different on each cloud, so the AWS entry and the Google Cloud entry need separate answers, taken from the grant step for that cloud. On revocation, the answer is shared: you can remove the read access later. Unlinking is a different matter, because only Anthropic can unlink an account or move it to another organization.